**Q: To abort a custom tool call from Java, I planned to send the error result first and kill my job afterward. Fine?**

Reverse the order. In Claude Managed Agents (beta) with async tools, first stop the work in your own code. Then send a `user.custom_tool_result` event with `isError` set to `true`. That is the Java and PHP name. C# and Go use `IsError`, and it is `is_error` otherwise. The text of the result should say that you stopped the call and whether you know the outcome, for example "Stopped by the client. It is unknown whether the upload finished." One exception applies: if the call still waits for your confirmation, deny it instead of sending a result.